Who checks the vendor? The question came up when two developers of a warehouse shift-swapping app found a company hosting tools they wanted their Claude API assistant to use. One assumed Anthropic had already done the checking.

The tools are offered through a remote MCP server, a server that gives remote access to services and tools over the MCP protocol and that developers reach with the Anthropic MCP connector API. Vetting it is the user's job. Anthropic's guidance is to connect only to remote MCP servers one trusts and to review each server's security practices and terms before connecting. Even the servers Anthropic lists as examples are third-party services that it does not own, operate or endorse.

So one of the two developers reads this vendor's security practices and terms first. If they add a second server later, it gets a separate review.